The `display` field, set inside the `thinking` parameter of a Claude Messages API request, takes two values. `"summarized"` fills the `thinking` field of each `thinking` block with a summary of the thinking, and `"omitted"` leaves it empty. The field works with `type: "adaptive"` (adaptive thinking) and with `type: "enabled"` (manual extended thinking). Claude 4.6 and earlier models default to `"summarized"`. A request to Claude Haiku 4.5 (`claude-haiku-4-5-20251001`) that turns on manual extended thinking therefore gets summaries without naming `display` at all.